A scripted Claude Code process that is still alive after Claude's turn has ended and stdin has closed may be waiting on something Claude launched earlier. Candidates are a command running in the background, a subagent or workflow that hasn't finished, a Monitor watch, or a `/loop` wakeup that is still pending. Staying open for such work is normal behavior for a non-interactive run, the kind started with the `-p` (or `--print`) flag as `claude -p`.